Aquarium hobbyists watch a tank-stocking agent compare fish species through tools. Its developer has set a `display` value in the `thinking` field on Claude Opus 5.6, so summaries now arrive. She has two ideas: group the summaries at the bottom of the chat, and save them as "the assistant's exact words" for a highlights feed.

Both ideas need changing. With `display` set to `"summarized"` or `"updates"` (beta, requiring the `thinking-display-updates-2026-08-18` header), the interface should walk through the response and render every `text` block and every non-empty `thinking` block in the order received. Empty `thinking` blocks have nothing to show. The summaries are meant only for display, because they aren't the original wording of Claude Opus 5.6, so the feed can't present them as verbatim.

Another option is to prompt Claude Opus 5.6 for progress updates, the longer text it writes between tool calls.